**With an OpenShell rule that allows only bash, which commands actually get through?**

Anthropic's claude-quickstarts openshell-policy project checked this on NVIDIA OpenShell 0.1.2 (Linux x86-64, Docker Engine 29.9, the supervisor logging `require_binary_identity:true`), using a rule that allowed only `/usr/bin/bash` to reach a host.

| Run | Decision |
|---|---|
| `bash -c 'exec 3<>/dev/tcp/HOST/443'` | allowed |
| `bash -c 'curl …; true'` (child of bash) | allowed |
| `bash -c 'sh -c "curl …; true"; true'` (grandchild) | allowed |
| `curl …` | denied |
| `sh -c 'curl …; true'` | denied |
| `bash -c 'curl …'`, `bash -c 'exec curl …'` | denied |

In the last row curl replaces bash, so it has no bash ancestor. Curl got through only where bash was its parent or grandparent.